# Design Note: Why MCP Standardized Its Group Governance

SEP-2149, a Model Context Protocol (MCP) proposal created on 2025-01-15 and now Final, set governance rules and a standard charter template for Working Groups (WGs) and Interest Groups (IGs). It is kept as a historical record, so later changes are not shown in it. Community interviews and feedback had identified six problems.

**Problems with decisions**

- *Unclear authority.* It was not always clear which decisions a working group could make autonomously and which required Core Maintainer approval. Hesitation and bottlenecks followed.
- *Inconsistent decision-making.* Groups worked under different norms. A decision from one meeting might be contradicted in another, with no clear process for resolving the conflict.
- *Missing escalation paths.* A stuck group had no clear route to resolution, which led to prolonged disagreements or abandoned initiatives.

**Problems with membership and boundaries**

- *Participation confusion.* People were uncertain who should take part, which levels of involvement existed and how to become more involved.
- *Scope creep.* Without explicit boundaries, a group could gradually move into areas owned by other groups or outside its mandate.
- *WG/IG distinction.* Participants could not always tell the two group types apart, so their expectations about outputs and commitment did not match.

**The design response**

Shared rules address unclear delegation of authority and inconsistent process. They apply to every WG and IG, and a group's own charter cannot override them. Any rule that treats WGs and IGs differently says so explicitly. The charter template addresses boundaries by requiring each group to define its specific scope.